**Q: If the goal was multiple transports, wouldn't it have been simpler for MCP to publish one spec for JSON-RPC and a second one for gRPC?**

SEP-1319, the Model Context Protocol (MCP) proposal created on 2025-08-08, weighed that option and judged it inferior. Keeping a separate, parallel specification for each transport, such as one for JSON-RPC and another for gRPC, would bring significant maintenance overhead and a risk of inconsistencies between them. The proposal instead separates payload definitions from RPC methods, which leaves a transport-agnostic data layer and a protocol-specific transport layer. That route was chosen as the most direct and non-disruptive way to reach the proposal's goals. SEP-1319 has Final status.